**`io.modelcontextprotocol/tasks` extension**

`io.modelcontextprotocol/tasks` is the official Model Context Protocol (MCP) extension for tasks. Tasks had been an experimental part of the core protocol until specification revision 2026-07-28 moved them into this extension under SEP-2663. The extension lets the server decide when to return a task handle, and the recipient is a client that declares the extension in the capabilities of its request.